**Q: I've used hookify for commands for a while. Is there a way to put a checklist in front of the agent at the point where it decides it's finished?**

Use a rule with `event: stop`, which matches when the agent wants to stop. The hookify plugin's writing-hookify-rules skill names three uses for these completion checks: reminders about required steps, completion checklists and process enforcement. Its example sets `pattern: .*` and puts the checklist in the message body:

```markdown
---
event: stop
pattern: .*
---

Before stopping, verify:
- [ ] Tests were run
- [ ] Build succeeded
- [ ] Documentation updated
```

A complete rule file also needs the required `name` and `enabled` fields.